**How can I tell from Terraform when an Anthropic RBAC role was made or last modified, and what format are the timestamps in?**

Read `created_at` and `updated_at` from the `anthropic_rbac_role` data source in the Anthropic Terraform provider. The `created_at` attribute gives the time when the RBAC (role-based access control) Role was created, and `updated_at` gives the time when it was last updated. Both are read-only Strings in the RFC 3339 datetime format. After looking up the role by its ID, you can reference either one:

```hcl
data "anthropic_rbac_role" "example" {
  rbac_role_id = "<RBAC Role ID>"
}

output "role_updated_at" {
  value = data.anthropic_rbac_role.example.updated_at
}
```